A Model Context Protocol (MCP) request can succeed without having any data to return. The 2026-07-28 schema has a name for that outcome, a result signalling success while holding no data. It adds no fields of its own and is declared as the general `Result` type under the name `EmptyResult`.

```typescript
// Success with no data
type EmptyResult = Result;
```